Over three days, a homeowner returns to a kitchen-renovation planner and continues the same Claude Managed Agents session. The web server begins a new root trace on every visit, so the developer searching by trace ID finds only one fragment of the project.

With OpenTelemetry tracing, a session's spans (the steps recorded in a trace) can be spread over several traces, for example when a later request is sent from a new root trace. With multiagent orchestration on, a session can also have several threads.

The attribute that ties everything together is `anthropic.session.id`. Grouping spans by `anthropic.session.id` across traces shows the whole session with all its threads. For the planner, that means one query returns spans from all three visits, whichever trace or thread they belong to.